Two versions of a Claude-powered warehouse-inventory agent are being compared, and the newer one trails. Opening its zero-scored cases, the developer finds several whose transcripts end in exhausted retries or contain an empty output. The runner never flagged them as errors.

Some eval harnesses score an infrastructure failure instead of raising an error for it, so the case shows up as an ordinary zero. The Claude API hill-climbing workflow (`/claude-api hillclimb`) accounts for this when it sorts a stalled loop's failures by root cause. A zero-scored case whose transcript carries infra markers (retries exhausted, stall ceilings, empty outputs) belongs in the "harness / infra" bucket, alongside cases that errored outright. The order of work matters here: the rule for handling these scored-in zeros is decided before scores are compared. The developer settles that rule first and only then judges the two versions.